**Entry cell: fixed regardless of the round-0 result**

The entry cell of the Claude model × effort staircase walk is the highest cost-plausible new-generation tier at low effort, and the round-0 diagnostic never moves it. That diagnostic profiles the workload by output-token share, turns per task and effort sensitivity, and its finding governs one thing: which rows receive the budget for repeat runs. Top rows get the repeats for one profile and bottom rows for the other, while the first probe is identical in both cases.